**I tried to re-add my imported project's folder, but it's greyed out in the Recent list. How am I supposed to pick it?**

The dimmed entry can't be selected, but it shows you the path. In Claude Desktop on third-party (3P), do this:

1. Open the imported project's page and click **Add** next to **Folder**. Select **Choose a folder** if the menu shows it.
2. Under **Recent**, find the dimmed project folder and note the path under its name.
3. Select **Choose a different folder**, go to that path in the folder dialog, and select the project's folder.
4. Start a new conversation in the project.

Claude can read the folder's files in Chat in that new conversation, subject to any folder limits that your administrator set. Repeat once for each imported project.